**Connectors and the plugin in Claude for Financial Advisors**

Claude for Financial Advisors, Anthropic's suite for advisory practices, reaches a firm's software through connectors. A connector lets Claude access a provider that the advisor relies on, such as a custodian, an asset manager or a wealth technology company, so that client information can be handled in one place. The connectors introduced with the suite were added to others already available in Claude, among them Microsoft 365, Salesforce, DocuSign, Box, S&P Global and Morningstar.

The Claude for Financial Advisors plugin is a form of packaging: it bundles advisor skills and connectors into a single install. Anthropic's announcement names nine providers that the plugin works with:

- BlackRock
- Charles Schwab
- Addepar
- Envestnet
- iCapital
- Orion
- Wealthbox
- Wealth.com
- Zocks

During guided setup, the advisor chooses which of the nine to connect.

Two entries on the list supply client relationship context. Wealthbox links Claude to client records and meeting history, which supports onboarding, meeting prep and follow-up. Zocks, an AI meeting assistant for financial advisors, passes Claude the client intelligence that it captures from conversations: profiles, goals, life events and commitments.

Anthropic's plugin should be distinguished from the plugins that some partners offer themselves. At the time of the announcement, BlackRock was launching one for Advisor Center, and S&P Global and LSEG already had theirs. BlackRock therefore appears in two roles, as a provider that Anthropic's plugin works with and as the publisher of its own plugin. S&P Global likewise appears both as an existing connector and as the owner of an existing plugin.